Hand-rolled markup on a chess-coaching site pairs a downloaded logo image with a form button so students can enter through their Claude accounts. Claude Platform OAuth supplies sample HTML for this Claude sign-in button: one anchor containing the inline Claude logo SVG, then the text. The logo's path data is shortened to `...` here:

```html
<a class="claude-button" href="/auth/claude">
  <svg xmlns="http://www.w3.org/2000/svg" viewBox="0 0 24 24" width="20" height="20" aria-hidden="true">
    <path fill="#D97757" d="..."/>
  </svg>
  Sign in with Claude
</a>
```

The `href` names the site's back-end route that starts the sign-in. The sample needs the Claude button CSS, a `<style>` block that defines `.claude-button` and goes in the page's `<head>`. Claude Platform OAuth is in beta, can change during that time, and might not be suitable for production use.